On Monday morning, an administrator at a market research firm finds that every attempt to add a new agent workspace is refused with a 403, while the ones his team set up last month keep running. He wonders whether the older ones are about to stop as well.

The call in question is the Claude API's beta Create Environment endpoint, `POST /v1/environments`. The explanation sits in the response body, in the field `error.details.error_code`. When the HTTP status is 403 and that field holds `environment_create_disabled`, Anthropic has turned off creating environments for this organization.

The restriction covers creation only: existing environments still work, so his team can carry on with the ones it already has. Because the endpoint can also return the general HTTP errors, he confirms the value of `error.details.error_code` before concluding that this is the cause of a particular 403.